Keep-tail compaction on the Claude Messages API (beta) summarizes the messages before a cut point and keeps the later ones verbatim after the summary block. With a model that has preserved thinking, and thinking blocks sent back, the cut has to meet a placement condition for kept thinking. One placement that qualifies is the end of a request you already made. Send exactly that request's `messages` in the compaction request, and keep everything the history has gained since then to follow the block.